**Support exchange: choosing and entering an SMTP password on Docker Compose**

*An operator of self-hosted Claude Managed Agents wrote in while setting up risk detection email.*

**Operator:** Our password generator offered three candidates: `tide'pool9`, `tidepool9\` and `tide\'pool9`. Are they all usable?

**Support:** Only the first. On Docker Compose the password can't end in a backslash, which rules out the second, and it can't have a backslash immediately before a single quote, which rules out the third.

**Operator:** I'll take the first. Does it go in the settings file beside `username`?

**Support:** No. The server reads it from its environment as `CMA_MAIL__PASSWORD`, so it belongs in `.env`. Surround the value with single quotes and write the single quote inside it as `\'`:

```text
CMA_MAIL__PASSWORD='tide\'pool9'
```

The backslash there is the escape and isn't part of the password. If your SMTP server had needed no sign-in, you would remove `username` and set no password at all.

**Operator:** Saved. What comes next?

**Support:** A restart. Pick a moment when no risk detection check is running, because restarting fails a check in progress. Work from a terminal where no `ANTHROPIC_`, `CMA_`, `SSL_CERT_` or proxy variables are set, and reuse the `-f` options or `COMPOSE_FILE` value that started the stack.

```bash
docker compose up -d --force-recreate cma-server
docker compose ps cma-server
```

**Operator:** And if the second command doesn't say `healthy`?

**Support:** Then read the output of `docker compose logs migrate cma-server`.